**Is `ant` 2.0.0 under a different license than the 1.x releases?**

*I noticed that the `ant` CLI now says Apache, and I remember it being MIT. Did this happen to the Python and TypeScript libraries as well, and at which release?*

Yes, it happened to the Claude API SDKs and the `ant` CLI alike. The dividing line is the first release that uses API version `2026-10-21`. Starting there, the license is the Apache License, Version 2.0. Examples of those first releases:

- `ant` CLI 2.0.0
- Python `anthropic` 2.0.0
- TypeScript `@anthropic-ai/sdk` 1.0.0
- C# `Anthropic` 13.0.0

Your memory of MIT is correct for anything older. A 1.x release of `ant` remains under the MIT License, as does every SDK release that came before the ones listed.